A greeting-card shop's Claude feature takes one line from the customer, such as "retirement, loves fishing", and returns a verse. To test it, the developer has spent a day designing a record format with fields for attachments, user history and locale. Most of them stay empty.

An eval, meaning a set of inputs, a way to run the app on each and a way to grade each output, needs no fixed schema for its cases. A case is whatever the flow's entry point consumes, the entry point being the function, endpoint or script that turns user input into the output. Often that is just a prompt string, and this verse writer is such a flow. She should read the function, confirm that it takes only the customer's line, and store one string per case. Extra fields belong only where the entry point reads them.